**Decision guide: does Android-MCP suit the job?**

Android-MCP is an MCP (Model Context Protocol) server that lets an AI agent work on an Android device. Four checks, each based on a statement in its Claude marketplace listing, help a team decide whether to use it.

**The kind of task.** According to the listing, agents driven by a large language model (LLM) can use Android-MCP for real-world tasks such as app navigation, UI interaction and automated QA testing. It says they do this without depending on traditional computer-vision pipelines or preprogrammed scripts. A team that wants an agent to move through an Android app and test it falls within these examples.

**The choice of model.** Under the heading "Bring Your Own LLM/VLM", where VLM means vision-language model, the listing states that the server works with any language model. By that claim, the server is not tied to one particular model.

**The pace of work.** The listing advertises "Real-Time Interaction" and puts typical latency between actions at 2 to 4 seconds. The figure is described as typical, so it is not stated as a guarantee. A task that needs actions to follow one another in under 2 seconds is faster than the typical range.

**The environment.** Three items make up the minimum requirements: Python 3.13 or higher, Android Debug Bridge (ADB) and the UV package manager. ADB has to be installed, and the Android device has to be both connected and authorized. A machine with an older Python version, or a device that has not been authorized, does not yet meet the requirements.